`deployment/cma-dispatcher` runs the dispatcher, the part of self-hosted Claude Managed Agents on Kubernetes that manages an environment's sandboxes. Ahead of an upgrade from 0.16.0 or earlier, its log reveals the deleted or lost sessions whose `/workspace` volumes the upgrade can permanently delete. Query it once per environment while the old release is running, putting that environment's namespace where `cma` appears after `-n`:

```bash
kubectl -n cma logs deployment/cma-dispatcher --since=6m \
 | grep "could not check the claim's session" | grep "403 Forbidden"
```